The `tres-erp-rule-suggestions` skill in the TRES Finance plugin for Claude Code closes its architecture discussion with two checks before any ERP rule is proposed. In Step 4d, Claude presents noise candidates such as SPAM and IGNORED together with their transaction counts and asks which to ignore. In Step 4e, it flags coverage gaps: assets without inventory accounts and tags without matching accounts in the chart of accounts. The stated principle is "Align on each layer before proposing rules. Don't present rules with `?` placeholders — resolve unknowns first."